**Briefing: the Consensus plugin in the Claude marketplace**

Consensus is one of the plugins listed in the Claude marketplace on claude.com. Its listing is at claude.com/marketplace/plugins/consensus and describes the plugin in a single line: "Consensus MCP server for AI-powered search across peer-reviewed scientific research papers".

That description has four parts:

- **The component.** The plugin provides an MCP server, which carries the same name as the plugin and is called the Consensus MCP server.
- **The function.** The server's stated job is search.
- **The method.** The listing calls the search "AI-powered".
- **The material.** The search runs across scientific research papers, and specifically across peer-reviewed ones, meaning papers that other researchers in the field evaluated before publication.

Below the description, the listing page shows a link labeled "Add to Claude", which opens in a new tab, followed by a heading that reads "What's included".

Within the marketplace address, the plugin sits under the `plugins` path and is identified by the lowercase name `consensus`.